A warehouse dispatcher at a building-supplies distributor in Georgia has trucks leaving every morning. Each shipment needs its electronic waybill, customers need electronic invoices, and later in the day he has to follow up on the documents he sent out. He wonders whether Claude could handle this paperwork from a written request.

The Waybill.ge plugin in the Claude marketplace covers this job. Its listing says that users can issue and track RS.GE e-waybills and e-invoices (electronic waybills and invoices) through Claude, in plain language. Both actions apply to both document types, so the dispatcher can ask Claude to issue an e-waybill or an e-invoice and afterwards ask it to track one. This sets the RS.GE documents apart from other parts of the plugin: the listing describes questions about accounting, deliveries, vehicles and bank accounts as read-only.